**Q: When the Common Room roi-attribution skill saves attributed accounts as a segment, I assume it finds them by company name. Correct?**

No, it uses the domain. The attribution work in Common Room's partner-built plugin for Claude produces matched CRM Account records, while the segment it saves holds Common Room organizations. The skill's first move when saving is therefore to have Claude find each matched Account record's organization in Common Room by domain, calling `commonroom_list_objects` with objectType Organization. The skill's action-first attribution path also matches rep actions to accounts on company domain. The organizations found in this lookup are the ones Claude later adds to the new segment with `commonroom_update_object`.